**Project tags fail with our parent key, so I figured chat tags are the workaround. Do they follow separate rules?**

They don't. In Claude Platform's Usage and Cost Analytics API (beta tag reporting, header `analytics-usage-cost-2026-08-24`), chat and session tags, requested through `claude_apps`, follow the project tag rules in three areas:

- **Parent organization keys:** Grouping or filtering by these tags returns a `400` error, so use each child organization's Analytics API key.
- **Request logs:** A filter's keys and values are in the URL and can appear in request logs. Grouping by the tag keeps the value out, though the key remains.
- **Keys and values:** Values are case-sensitive and keys aren't. Values for one key combine with OR, and different keys combine with AND.